A developer on a medical-scheduling product uses a shared helper that adds the same betas to every Claude API call. When he looks up a customer to see where they stand in Anthropic's safeguards program, the part of the response that should hold the status is absent. The helper's list includes a beta whose name begins with `user-profiles-`.

That beta is a likely cause. A customer's Enterprise Frontier Safeguards (EFS) status is `programs.efs` on the user profile, and some betas whose names start with `user-profiles-` leave out `programs` (`Programs` in C# and Go).

The first step when an expected EFS status is missing is to read it again. He retrieves the individual user profile without any beta whose name starts with `user-profiles-`, then reads `programs.efs` from that response.